"Skill" has a specific meaning in Claude Managed Agents (beta): a filesystem-based resource, reusable across tasks, that holds domain-specific expertise. Its contents are workflows, context, and best practices, and their effect is to make a general-purpose agent act as a specialist. No skill is special in how it gets invoked. The agent uses any of them automatically when it is relevant to the task at hand.